**`within 2000ms of the last; dropped` (Claude Code before v2.1.290)**

This debug log text came from Claude Code releases before v2.1.290. It marked a toast that a mod raised with `$.ui.toast` within two seconds of the last toast Claude Code had shown for that same mod. Claude Code dropped the newer toast, so it didn't appear, and the log line for it carried this wording.